Some of the notes kept by a greenhouse-monitoring agent disappeared overnight, even though the nightly maintenance role carried an AWS IAM deny on `aws-external-anthropic:Delete*`. The notes are memories inside a memory store on Claude Platform on AWS, and `DeleteMemoryStore` concerns only the store as a whole.

Changes to individual memories, and redaction of a memory version, map to `UpdateMemoryStore`:

```text
POST   /v1/memory_stores/{id}/memories
POST   /v1/memory_stores/{id}/memories/{id}
DELETE /v1/memory_stores/{id}/memories/{id}
POST   /v1/memory_stores/{id}/memory_versions/{id}/redact
```

A `Delete*` deny therefore leaves single-memory deletion and version redaction allowed. The same gap exists in the other direction: a `Create*` deny covers `CreateMemoryStore` but still lets a role create individual memories. To keep the maintenance role off these four routes, the grower's developer has to deny `UpdateMemoryStore` by name.